**Opening Claude Desktop on a folder straight from the shell**

A developer who has already changed into a project directory may want the Claude Desktop app pointed at it, with no Claude Code session starting in the terminal first. From Claude Code v2.1.285 onward, a flag handles this:

```bash
claude --desktop
```

Every platform, version, and provider requirement of the `/desktop` command applies to `--desktop` as well, so Linux, for instance, still needs v2.1.335 or later and a graphical desktop.